Running an approval policy in observe mode can still cost money: if the policy relies on Claude's review, it sets off a Code Review that is billed. Any classifiers the policy contains are likewise charged for the tokens they consume. Beyond those two items, Anthropic applies no base charge to the beta agent that carries out the policy, Claude Approvals, a component of Claude Ship.